**Worked Example: Setting Up Classes With ClassDojo's Photo Roster Import**

Sidekick is the Claude-powered AI teaching assistant that ClassDojo gives to every teacher. It helps with lesson planning, creating activities and developing interventions for individual students. Anthropic's case study on ClassDojo illustrates the time it saves with the photo-based roster import.

*The old process.* A teacher entered student information by hand. According to the case study, setting up a roster this way took 20-30 minutes.

*The new process.*

1. The teacher snaps a photo of the class roster, or of the entire school directory.
2. Claude-powered AI makes sense of the data structure, which differs from one roster to another, and processes the content.
3. For a school directory, existing records are matched and updated.

*The result.* The case study says setup now takes seconds. ClassDojo has seen teachers create a half-dozen full classes in under two minutes. At 20-30 minutes each, six rosters entered manually would have taken two to three hours.

*Why ClassDojo targets this kind of work.* Brendan Kereiakes, ClassDojo's Product Lead for Core, Growth & Teacher AI, said many teachers report that paperwork takes half their time, producing twelve-hour days and burnout. He named lesson planning, behavior interventions and written communications, to colleagues and to parents, as the largest demands.

*Why ease of use matters.* Kereiakes noted that teachers are not professional prompt engineers and need intuitive tools. He said that, whereas many AI models struggle with humor, emotion and conversation, Claude consistently gave responses that "felt warm, thoughtful, and aligned with the way teachers and families naturally communicate."